# Code review: turning on real plugin names in Claude Code telemetry

**The change.** A pull request adds one variable to the managed settings that already configure the organization's OpenTelemetry exporter for Claude Code. Only the new entry is shown.

```json
{
  "env": {
    "OTEL_LOG_TOOL_DETAILS": "1"
  }
}
```

**Author's description.** "Plugins from our own marketplace have no usable names in the backend. This gives us plugin and marketplace names everywhere."

**Comment 1: the diagnosis is right.** Only plugins from official-tier marketplaces are described as reporting both names verbatim. For other plugins that aren't built in, ours included, plugin and skill events redact or omit `plugin.name` and `marketplace.name` by default.

**Comment 2: the placement is right.** `OTEL_LOG_TOOL_DETAILS` has to be `1` on the machines that export telemetry, and the `env` block of the exporter's managed settings is a suitable place to set it.

**Comment 3: list what changes.** Today `plugin_loaded` reports the literal string `third-party` for both attributes. `plugin_installed` and `skill_activated` omit them, and `skill_activated` reports `skill.name` as `custom_skill`. After this change all three events carry real names, so queries that filter on `third-party` or `custom_skill` will need another look.

**Comment 4: "everywhere" overstates it.** The cost counter attributes API spend to a plugin when the active skill or subagent belongs to one. For our plugins, its `plugin.name` is `third-party` or the real name by default and will be the real name after this change. Its `marketplace.name` is absent now and will remain absent. Please correct the description, and don't group our plugins' spend by marketplace on that counter.